Gaps in a patent search, such as design patents, foreign equivalents, named-assignee sweeps, NPE (non-practicing entity) portfolios and SEP (standards-essential patent) declarations, are written down alongside the databases used, the query approach, the date window and the jurisdictions covered. All of that fills a Search scope section. Before it, a Subject section describes the product, the technical detail reviewed, whether the product is pre-launch, near-launch or shipping, and the jurisdictions in scope for making, using, selling, offering or importing per § 271. Both sections belong to the memo of `fto-triage`, the freedom-to-operate skill in the ip-legal plugin of Anthropic's claude-for-legal repository.